**Claude Code platform code signatures on macOS and Windows**

Platform code signatures are native operating system signatures that individual Claude Code binaries carry where the platform supports them, in addition to the GPG-signed release manifest that lists each binary's checksum. On macOS the signer is "Anthropic PBC", and Apple has notarized the binary. On Windows the signer name includes a comma: "Anthropic, PBC". Each platform has its own verification command.

macOS:

```bash
codesign --verify --verbose ./claude
```

Windows:

```powershell
Get-AuthenticodeSignature .\claude.exe
```